**`organization_type_not_supported` and `parent_organization_required`**

`organization_type_not_supported` and `parent_organization_required` are the two error codes specific to the Claude API's List RBAC Roles endpoint, `GET /v1/organizations/rbac_roles` (beta, Claude Enterprise organizations only). Each comes with HTTP status 400. The code is the value of `error.details.error_code` in the response body. The endpoint can also return the API's general HTTP errors in addition to these two.